**Copies that outlast sharing**

*Question:* If I stop sharing my Claude artifact, everything in it goes back to being mine alone, correct? I figured turning off sharing pulls it all back.

*Answer:* Not entirely. People in your organization who can open a shared Claude artifact can usually duplicate it as well. A duplicate includes the saved entries that person could see at the moment they made the copy, and they keep that copy after you stop sharing. Ending the share therefore doesn't take back a duplicate someone already made. Review the artifact and its saved entries before you share it, and add only the specific people who need it when the audience should be small.